**Why one teammate sees a terminal prompt and another doesn't**

Tomás and Lin share a Go project in VS Code. When Tomás asks about a failed test run, he gets an approval prompt first. Lin asks the same question and often sees none.

In the Claude Code VS Code extension (version 2.1.339 or later), Claude can look up terminal commands and open tabs. Unless a permission rule has been added for those lookups, the permission mode, which controls when Claude asks for approval, decides whether a prompt appears:

- **Manual or Accept edits**: Claude asks by default. The **Allow reading this terminal text?** prompt shows the text Claude would receive.
- **Auto, Plan, or Bypass permissions**: Claude might not ask. If a `Read` deny rule exists, it asks before reading the terminal.

Tomás works in Manual and Lin in Auto. Lin can switch by clicking the mode's name at the bottom of the prompt box.